**Q: I cloned anthropics/cwc-workshops and opened the first two phases of How We Claude Code, expecting a finished spec and some mockups. All I see is a prompt file. Did my clone go wrong, or is something missing?**

Your clone is fine. In the How We Claude Code workshop, phases 1 and 2 ship as prompts only. Each of those two folders, `phase-1-exploration/` and `phase-2-planning/`, contains a `PROMPT.MD` file, and you are meant to run it yourself. Running the phase 1 prompt reproduces the product spec, and running the phase 2 prompt reproduces the design explorations. Phase 3, in `phase-3-verify/`, is different: it is the fully built artifact, a React app that you can install and start.